**Q: What happens in the Python Claude Agent SDK when the primary model is unavailable? I remember model fallback being a TypeScript-only thing.**

The Python SDK gained it in version 0.1.7. That release of the Python Claude Agent SDK added automatic fallback model handling, which brought it to parity with the TypeScript SDK on this point. When the primary model is unavailable, the SDK automatically uses a fallback model, meaning a second model that stands in for the first.

The change was made to improve reliability. If your memory comes from a Python version earlier than 0.1.7, upgrading to 0.1.7 or later gives you the fallback handling.